Creating a certificate authority (CA), getting it added, and issuing and renewing the proxy's server certificate can all be left to the software when you install an MCP tunnel in Claude Enterprise. The tunnel stack's setup component does that work, and the key of the CA lives in the deployment. Of the three certificate options, the one that hands over this much is the setup token.